Before writing onboarding tips, Mateo wants to see which terminals his colleagues use with Claude Code and who uses each one. He drafted a shell snippet that would label every machine by hand, then looked for the settings that might do it for him.

He needs neither, because Claude Code adds three attributes to its OpenTelemetry metrics and events on its own. `terminal.type` is always included when detected, with values such as `iTerm.app`, `vscode`, `cursor` or `tmux`. `user.email` is always included when available; it comes from the user's sign-in or, in a cloud session, from the session's own credentials. `organization.id`, the organization UUID for authenticated sessions, is also always included when available.

With telemetry enabled through `CLAUDE_CODE_ENABLE_TELEMETRY=1` and an exporter configured, Mateo filters by organization and groups by `terminal.type` and `user.email`.